# Troubleshooting: the model you chose in Claude Code doesn't hold

**Symptom.** You saved a default model with `/model`, or your administrator changed a model setting, and Claude Code starts on something else.

**Check whether your user file is writable.** A choice saved for new sessions from inside Claude Code, such as a default model, goes into the user settings file, `~/.claude/settings.json`. When another tool generates that file or links it to a read-only copy, you may be unable to write to it. The choice then lasts for the current session and disappears in the next. Set the key in the generating tool, or swap in a file that you can write to.

**Check the lifetime and the precedence.** With a writable file, two questions remain. Was the change for one session only? Does a higher level, such as a project file or managed settings, set the same key?

**Check delivery of managed settings.** Managed settings are the ones your organization deploys, and they reach a running session on a delivery schedule. Restart the session before anything else, then run `/status`. If it names a source other than the one your administrator edited, a higher-priority source is in effect.

**Check for a host app.** An app that runs Claude Code inside itself can set `CLAUDE_CODE_PROVIDER_MANAGED_BY_HOST`. In that case Claude Code prefers the app's model configuration to the `model`, `fallbackModel`, `modelPicker` and `modelOverrides` keys from every managed source. The app's configuration also wins over model-selection variables in a managed `env` block, such as `ANTHROPIC_MODEL` and the `ANTHROPIC_DEFAULT_*_MODEL` family. A managed `availableModels` allowlist remains in force unless the app supplies its own.